**Adding a row to `connector-call-shapes.md`**

`connector-call-shapes.md`, the shared table of required connector parameter shapes in Anthropic's small-business plugin, carries its own rule for growth. When a call fails on shape and succeeds on retry, the new row is added to this file rather than to one skill, so every skill that touches the connector gets the fix at once. The file is kept to call shape. Behaviour traps go in the connector's own trap file, such as `quickbooks-report-traps.md` or `gmail-inbox-traps.md`.